Hundreds of permutations of one system prompt, differing by first versus fifth app, free user versus subscriber, and the app's category and features, made that prompt a bottleneck for a vibe-coding company. A second bottleneck was native mobile infrastructure, which only mobile-experienced engineers could alter. Until Claude Fable 5, such interdependent core work at Base44 waited for one of its top three engineers or a specialist to free up, as Anthropic reported in July 2026.